**My MCP server's tools changed mid-session, but the TypeScript tutorial chatbot still offers Claude the old ones. Bug?**

That is how the client is written. The TypeScript client in the Model Context Protocol (MCP) "Build an MCP client" tutorial (TypeScript MCP SDK 2.0.0 or higher) asks the server for its tools exactly once, inside `connectToServer`, immediately after the connection is made:

```typescript
await this.mcp.connect(this.transport);

// The tools are listed once, here; this client doesn't follow later changes.
const toolsResult = await this.mcp.listTools();
```

`this.mcp` is the SDK's `Client` object. The result is converted and stored in `this.tools`, and every later request to Claude sends that stored list. A tool that the server adds, removes or edits after the connection is not reflected in what this client tells Claude.